**I have no answer key for the questions I send Claude. Is there a check for made-up details that needs nothing but the prompt itself?**

Best-of-N verification fits that case. Send Claude the identical prompt multiple times, collect the outputs and compare them. Places where the outputs disagree could indicate hallucinations, meaning text that is factually incorrect or inconsistent with the given context.

As an illustration, if you ask when a company was founded and the runs return different years, that detail deserves a closer look. An inconsistency is a possible sign, not proof that a particular run is wrong. Best-of-N verification, like the other techniques for reducing hallucinations, doesn't eliminate them entirely, so validate critical information separately, especially where the decision is high-stakes.